Three interface goals map to three Claude Platform options. To let readers see how Claude reasoned, show a summary of the thinking. To surface nothing but the notes between tool calls, use progress updates. To fill the text-free wait in a streamed response with a one-line report of the current work, without exposing the reasoning, use thinking titles. That last option is a Messages API beta, requested by streaming with `thinking.display` set to `"titles"` and the `thinking-display-titles-2026-12-01` beta.